A student named Oluwaseun is writing his first event callback for a Claude agent in Python. He knows that the CLI expects a key called `continue`, so he has written a helper that renames keys in his return value before it leaves the function.

He can delete the helper. In the Python Agent SDK (`claude-agent-sdk`), hook return values use `continue_` with a trailing underscore, and the SDK automatically converts it to `continue` when it sends the value to the CLI. The field belongs to `SyncHookJSONOutput`, the synchronous hook output type. It says whether to proceed and defaults to `True`. The same convention applies to `async_` in `AsyncHookJSONOutput`, which is converted to `async`.

```python
from typing import Any
from claude_agent_sdk import HookContext


async def halt(
    input_data: dict[str, Any], tool_use_id: str | None, context: HookContext
) -> dict[str, Any]:
    return {"continue_": False, "stopReason": "Stopped by my hook"}
```